A Content-Security-Policy that blocks WASM (WebAssembly) files breaks loading in the Zoom Meeting SDK Web. Putting `wasm-unsafe-eval` in the `script-src` directive resolves it, and `unsafe-eval` in the same directive is the alternative. The Zoom plugin's common-issues guide in anthropics/knowledge-work-plugins prescribes this change for the message "Failed to load WebAssembly module".

```
script-src 'self' 'wasm-unsafe-eval' ...
```